# Choosing a constraint for a string field in Claude structured outputs

Structured outputs is the Claude API feature that holds Claude's JSON outputs and strict tool inputs (tools with `strict: true`) to a JSON Schema. A string field can be restricted in four ways, and the kind of value decides which one fits. Some rules and limits differ on Claude 5.5 and earlier models.

**The value comes from a closed list.** Use `enum`, or `const` for a single fixed value. The output matches these values exactly. Entries can be strings, numbers, booleans, or nulls, and a complex type inside an enum causes a 400 error.

**The value has a well-known shape.** Use one of the ten supported string formats: `date-time`, `time`, `date`, `duration`, `email`, `hostname`, `uri`, `ipv4`, `ipv6`, or `uuid`.

**The value follows your own convention.** Use `pattern`, a regular expression. You can anchor it with `^...$` for a full match or leave it unanchored for a partial match. The available pieces are the quantifiers `*`, `+`, `?` and simple `{n,m}` cases, the character classes `[]`, `.`, `\d`, `\w` and `\s`, and groups `(...)`. Backreferences (`\1`, `\2`), lookahead and lookbehind (`(?=...)`, `(?!...)`), word boundaries (`\b`, `\B`), and complex `{n,m}` quantifiers with large ranges are unsupported. Simple expressions work well, and complex ones might produce a 400 error.

**Only the length matters.** Check it in your own code. The API accepts `minLength` and `maxLength` without enforcing either.

| Field | Choice |
|---|---|
| Shipping speed | `"enum": ["standard", "express"]` |
| Delivery day | `"format": "date"` |
| Warehouse bin such as `B-17` | `"pattern": "^[A-Z]-\\d+$"` |
| Note of at most 280 characters | Length check after parsing |